**Q: After the initial integration, what did Harvey intend to do next with Claude?**

At the time of Anthropic's case study on Harvey, the legal AI company planned to expand Claude's role in areas where deep reasoning matters most. Harvey was particularly interested in the growing interplay between models and agents, especially as it shows up in products like Workflows, where a Harvey agent guides users through complex legal tasks. Niko Grupen, Harvey's Head of Applied AI, said: "This ecosystem of models and their instruction-following capabilities become really important as we innovate." These were stated plans rather than completed work, and no timeline was given for them.